The law-student plugin in Anthropic's claude-for-legal GitHub repository is a study tool for law students, from 1L through bar prep. Its content-generating skills flag their confidence inline, using bracketed markers such as `[VERIFY: claim — check source]` and `[UNCERTAIN: specific reason]`. A rule statement or flashcard with no marker is one the skill is confident in. The plugin's README still warns: "Trust the flags more than the absence of flags". An unflagged rule does not replace the student's own source-checking before an exam.